`setExternalVideoSource` is the `IZoomVideoSDKVideoHelper` method that the "Send Raw Video" example uses to register a virtual camera. The example belongs to the Windows Video SDK skill of the partner-built Zoom plugin in anthropics/knowledge-work-plugins. Its `StartVirtualCamera()` function first obtains the helper from `sdk->getVideoHelper()` and returns if that pointer is null. Next it creates a `VideoSource`, the example's own implementation of `IZoomVideoSDKVideoSource`, hands it to the helper, and compares the result with `ZoomVideoSDKErrors_Success`.

```cpp
IZoomVideoSDKVideoHelper* videoHelper = sdk->getVideoHelper();
if (!videoHelper) return;

VideoSource* videoSource = new VideoSource();

ZoomVideoSDKErrors err = videoHelper->setExternalVideoSource(videoSource);
if (err != ZoomVideoSDKErrors_Success) {
    std::cout << "setExternalVideoSource failed: " << err << std::endl;
    return;
}
```